**Enterprise Frontier Safeguards standing is not visible in a list**

Listing user profiles in the Claude API (beta) reveals nothing about Enterprise Frontier Safeguards, because every listed profile carries `null` for that program. The standing is readable by retrieving one profile. Even then a value appears under only two conditions: the platform's attestation for the program is in place on that profile, or the entity behind it has applied. The field is `programs.efs`, and `user-profiles-2026-09-04` and earlier beta headers omit the whole `programs` object.